A game studio lets an agent publish builds from machines that the studio operates. A producer spots the wrong version, interrupts the agent, and sees the publish step marked as an error. The team treats that mark as proof that nothing will ship.

It isn't proof. In Claude Managed Agents (beta) with async tools, an interrupt ends the agent's scripts, and the server closes their open calls by writing results with `is_error` set to `true`. In a self-hosted sandbox, however, a worker can still run a call that the server has closed. One such moment is when the worker next claims the session, so the publish could happen later.

For a self-hosted sandbox, don't rely on a closed call to prevent an action. If the build must not go out, the studio needs to block the publish by some means other than the closed call.